To make one self-hosted Claude Managed Agents deployment reject the single sign-on tokens of another, make sure that no two deployments share a value in `audiences`. Role assignment needs care as well when a deployment exists for a particular trust level, such as trusted or untrusted code. There, roles go only to callers permitted at that level, and `default_role` is left unset.